An admin deciding whether the Claude Office add-in can keep using Anthropic's default Entra app can check four conditions. Consenting Outlook's Microsoft Graph permissions against the company's own app means setting `graph_client_id`. An access token whose audience is the company's API calls for `entra_scope`. Having a gateway or Foundry resource validate a token audienced to it uses `gateway_auth_source=entra`. A tenant outside the commercial cloud, the only place Anthropic's app exists, sets `graph_cloud` to something other than `global`. If any of these applies, the claude-for-msft-365-install plugin directs the admin to register an Entra app in the company's tenant.